**My coding bot on the Claude API stumbles at the occasional tough judgment call. I figure the only fix is upgrading the whole thing to a frontier model. Right?**

Upgrading everything is one route, but there's a common alternative built for hard decisions: the executor-advisor pattern. The executor is the model carrying out the task. When it reaches a hard decision, it escalates that decision to an advisor.

As a multimodel strategy, this pairs a lower-cost model with a frontier model so that most tokens are billed at the lower rate. Your bot's ordinary edits would stay with the lower-cost executor, and the tough calls would go up to the frontier advisor. Include those tough calls in your benchmark tests, so you can see whether escalation closes the gap.